ERP Post-Sync, API type `POST_SYNC_JOURNAL`, is the TRES Finance report for verifying what TRES actually sent to the ERP (enterprise resource planning system). It belongs to the ERP Reports category, and its counterpart, ERP Pre-Sync, is the preview before sync. The tres-report-advisor catalog in the TRES Finance plugin for Claude Code describes a single raw_data tab of 8 columns, including TX Hash, Date, Debit/Credit Account, Amount, Sync Status, ERP Document Number and Error Message.